Marcus, a network engineer at a regional newspaper, is told to opt the site out of Anthropic's crawling. His habit is to solve such requests at the firewall, so he prepares to drop all traffic from the crawlers' IP addresses.

That approach may not work correctly, and it may not guarantee a lasting opt-out. Blocking the addresses that Anthropic's bots operate from impedes Anthropic's ability to read robots.txt, the file that carries a site's instructions to crawlers. Opting out requires modifying that file.

Marcus should skip the firewall rule and add a directive to robots.txt in the top-level directory, repeating it for each subdomain to be opted out. For ClaudeBot, which gathers possible training content:

```
User-agent: ClaudeBot
Disallow: /
```

The other two Anthropic bots, Claude-User and Claude-SearchBot, can be named in the same way if the newspaper wants them blocked as well.